`tool_use_id` takes its value from Claude's response rather than from your code. In the Claude Messages API, this field of a `tool_result` block (a tool's output) has to equal the `id` of the `tool_use` block (Claude's tool call) that it answers. Anthropic's weather example uses `toolu_01T1x1fJ34qAmk2tNTrN7Up6` in both places.

```json
{
  "type": "tool_use",
  "id": "toolu_01T1x1fJ34qAmk2tNTrN7Up6",
  "name": "get_weather",
  "input": { "city": "San Francisco" }
}
```

```json
{
  "type": "tool_result",
  "tool_use_id": "toolu_01T1x1fJ34qAmk2tNTrN7Up6",
  "content": "Morning fog, then sun. High of 64°F, wind 15 mph."
}
```